**Loading one MCP server with many sessions**

Connection limits, the cost of setting up a session, per-session state and contention between sessions stay hidden in a default MCP Inspector load run, where all calls travel over a single shared connection. To surface them, spread the load over several independent connections that copy the transport, headers and OAuth. This needs an HTTP or SSE server: on stdio each connection starts a separate server process, so you would be measuring isolated servers, and the Inspector exits `1` with `load_flag_conflict`. The flag is `--load-connections <n>`.